A museum's lone web developer sets things up with shell scripts and has no SDK installed. She needs an agent that polishes exhibit captions, with no shell and no web tools.

One raw HTTP request to Claude Managed Agents (beta) creates it. She exports her key as `ANTHROPIC_API_KEY` and runs cURL:

```bash
curl -X POST https://api.anthropic.com/v1/agents \
  -H "Content-Type: application/json" \
  -H "x-api-key: $ANTHROPIC_API_KEY" \
  -H "anthropic-version: 2026-10-21" \
  -H "anthropic-beta: managed-agents-2026-04-01" \
  -d '{
    "name": "Restricted Agent",
    "model": "claude-opus-5-6",
    "tools": [
      {
        "type": "agent_toolset_20260401",
        "default_config": { "enabled": true, "permission_policy": { "type": "auto" } },
        "configs": [
          { "name": "bash", "enabled": false },
          { "name": "web_fetch", "enabled": false },
          { "name": "web_search", "enabled": false }
        ]
      }
    ]
  }'
```

Four headers carry the content type, API key, API version and beta name. The body selects `claude-opus-5-6` and attaches the built-in toolset, `agent_toolset_20260401`. Its `default_config` leaves tools on under the `auto` permission policy, where a call can pause for her approval. The `configs` array disables `bash`, `web_fetch` and `web_search` by name.